An MBA student named Hye-jin is checking a company summary for her investment club. The table shows three years, yet even the oldest column has a revenue growth figure, and she cannot see what it was compared against.

The explanation lies in how the tear-sheet skill in the S&P Global plugin (GitHub repository anthropics/financial-services) builds the Financial Summary of its Equity Research Tear Sheet. The skill tells Claude to pull 4 fiscal years of revenue, gross profit, EBITDA, net income, EPS, free cash flow, total debt, and cash and equivalents. Only 3 years are displayed. The earliest year is used solely to compute year-over-year growth, since the first displayed year needs a prior year as its base.

The skill has the raw values written to `/tmp/tear-sheet/financials.csv`, which is where Hye-jin would look for the fourth year.